Dimensions, measures and security policies are all parts of the semantic-layer metrics views used in projects on the Rill business intelligence platform. An agent equipped with the Rill plugin from the Claude marketplace has a dedicated skill for this resource type among the plugin's eight, and that skill is named rill-metrics-view.